**Q: How long is the quarterly results report that the Earnings Reviewer plugin for Claude writes, and which companies is it for?**

The report runs 8-12 pages and 3,000-5,000 words, according to the plugin's Claude marketplace listing. It comes from the earnings-analysis skill, which creates professional equity research earnings update reports that analyze a company's quarterly results. The listing describes the format as fast-turnaround. One condition applies to the subject of the report: earnings-analysis is for companies already under coverage, meaning companies that the analyst already follows. It is one of six skills that the Earnings Reviewer plugin includes.